**What problem was eSentire trying to fix when it built AI investigations on Claude?**

It needed to match attacker speed without giving up depth. Anthropic's eSentire case study says AI-powered attacks now run at thousands of requests per second, a pace no human security operations center (SOC) team can match. eSentire had to investigate live threats across thousands of heterogeneous customer environments, correlate signals across endpoint, identity, network, and cloud layers, and reason about attacker intent with incomplete information. It wanted senior-analyst depth on every signal, including those not flagged as critical. CPTO Dustin Hillard said: "When attackers can run AI agents that move faster than any human SOC, the only viable response is AI that defends at the same speed and depth."